`~/.claude/CLAUDE.md` (your user-level instructions), the organization's managed `CLAUDE.md`, and `.claude/rules/` files sit outside the check that Claude Code runs before reading `AGENTS.md`. That check, active by default in v2.1.277 and later, looks only for a `CLAUDE.md`, `.claude/CLAUDE.md`, or `CLAUDE.local.md` in the working directory or above it. The user file, the managed file, and the rules files don't count toward it, so they never block `AGENTS.md`, and they keep loading alongside it.